**Why are my thinking blocks empty on Claude Opus 5.6?**

*I print `block.thinking` from the Claude API TypeScript SDK and get blank output. Is the model skipping its thinking?*

The blank text comes from a display default. The `display` setting inside `thinking` decides whether thinking text is returned, and it defaults to omitted on Fable 5/5.1/5.2, Mythos 5/5.1/5.2, Opus 4.7 and later, and Sonnet 5 and later. With that default the thinking text is empty. Claude Opus 5.6 always has thinking on, so an empty string does not mean it was disabled. Opt in to the text by adding `display: "summarized"` to the request:

```typescript
thinking: { type: "adaptive", display: "summarized" }
```